# How to Assess Revenue Quality with the Unit-Economics Skill

These steps follow the unit-economics skill in the private-equity plugin of Anthropic's anthropics/financial-services repository. ARR means annual recurring revenue, and ACV means annual contract value.

1. **Request the data.** Always ask for raw customer-level data if it is available, since aggregate metrics can hide problems. Push for cohort data in particular, because the skill treats cohort analysis as the single most important view for revenue quality.

2. **Build the ARR bridge.** It runs Beginning ARR → New → Expansion → Contraction → Churn → Ending ARR. Keep contracted ARR distinct from actual recognized revenue.

3. **Build the cohort matrix.** This vintage analysis shows how each annual cohort retains and grows. The skill's sample matrix is:

| Cohort | Year 0 | Year 1 | Year 2 | Year 3 | Year 4 |
|---|---|---|---|---|---|
| 2020 | $1.0M | $1.1M | $1.2M | $1.1M | |
| 2021 | $1.5M | $1.7M | $1.8M | | |
| 2022 | $2.0M | $2.3M | | | |
| 2023 | $3.0M | | | | |

Present absolute dollars alongside an indexed view in which Year 0 = 100%. Indexed, the 2020 row reads 100%, 110%, 120%, 110%.

4. **Measure the remaining revenue quality metrics.** Compute the top 10, 20 and 50 customers as a percentage of total revenue. Split revenue into recurring, non-recurring and professional services. Describe contract structure through ACV distribution, multi-year percentage and auto-renewal percentage.

5. **Score the result.** Once the metrics have been benchmarked, rate six factors from 1 to 5, with notes, and add an overall score. The factors are recurring percentage, net retention, customer concentration, cohort stability, growth durability and margin profile.